**Instructions and Memory on the Environment card**

**Instructions** and **Memory** are entries that the **Environment** card can show in the session details panel, the cards beside the chat in Claude Desktop's Code tab. When they appear in a local session, clicking them lets you view and edit the folder's `CLAUDE.md` and the auto memory saved on your computer. For a saved local environment, opening **Edit environment** also gets you there. The feature needs a Pro, Max, Ultra, Team, or Enterprise plan and Claude Desktop v18.19841.0 or later.